# Code review: treating every dropped thinking block as a history bug

**Change under review.** A Claude API service running Claude Fable 5.2 logs entries from `input_transformations`, the response list that reports dropped `thinking` blocks when the beta header is on. The patch files a "history was edited" ticket for every entry of this type:

```json
{"type": "thinking_dropped", "reason": "model_binding_mismatch", "path": ...}
```

**Comment 1: branch on `reason`.** The entry shown is not an edit. It appears when our fallback sends the conversation to an older model such as Claude Opus 5.5 or Claude Fable 5.1. Nothing released before Claude Fable 5.2 and Claude Mythos 5.2 can read their blocks, so the fallback drops them and still returns 200, in `"error"` mode as well as `"drop_block"` mode.

**Comment 2: the edit signal is `prefix_binding_mismatch`.** On Claude Fable 5.2 and Claude Mythos 5.2 it appears when `prefix_mismatch_behavior` is `"drop_block"`. Without that setting, an edited history gets a 400.

**Comment 3: handle `organization_binding_mismatch`.** Blocks from Claude Fable 5.2 and Claude Mythos 5.2, like those from Claude Haiku 5.5, are usable only in the producing account or one linked to it. A different account sending them sees them dropped with this reason, on the Claude API and, where offered, Google Cloud Vertex AI.

**Comment 4: account standing is another non-edit cause.** The API can omit a block produced by another account that is no longer in good standing. The request succeeds and the model answers without that reasoning. This covers requests to Claude Fable and Claude Mythos models, Claude Opus 5, Claude Opus 5.5, Claude Opus 5.6, Claude Sonnet 5.5, Claude Sonnet 5.6 and Claude Haiku 5.5. Repairing history code will not bring such a block back.